**Q: I'm new to Claude Managed Agents and working through StockPilot. What does the deploy command do, and which file am I supposed to edit?**

The StockPilot workshop's deploy step is one command:

```bash
uv run deploy starter
```

It uploads 5 data CSV files, the legacy tool module and 5 skills, then creates or updates your agent and environment on Claude Managed Agents. That takes about 20 seconds, and the output ends with a Console URL. Opening the URL shows the agent's config: system prompt, tool list and attached skills. Edit `agents/starter/agent.py`, which is the source that `deploy` pushes. Leave `agents/before/` alone, since it holds the original agent, is read-only, and runs locally on the raw Messages API.